**Q: Is dd-meeting-prep a tool for writing up notes once a diligence call is over?**

No, it belongs on the other side of the call. The dd-meeting-prep skill, from the private-equity plugin in Anthropic's anthropics/financial-services repository, is meant to be used before any diligence meeting or call, and its job is preparation. Its description lists the phrases that trigger it: "prep for management meeting", "diligence call prep", "expert call questions", "customer reference questions" and "meeting prep for [company]", where the bracketed word stands for the name of the company being examined. A request worded like any of those, made ahead of the session, is the intended way to bring the skill into play.